A working model in Claude Managed Agents does not compose a question when it wants guidance from its more capable advisor model. The advisor sees the entire conversation up to that moment, so there is nothing to pass along as an argument. For that reason, the platform turns the advisor entry in the `multiagent.agents` roster into an input-free tool on the working model's primary thread. Under the `managed-agents-2026-04-01` beta header, that runtime tool is named `advisor`.